A game developer pastes his tunnel address into Slack's settings, sees "Your URL didn't respond", and can't save. He is setting up the Slack × Claude Managed Agents bridge from Anthropic's claude-quickstarts repository and did the steps out of order. Slack verifies the address the moment it is saved, so `bun run dev` has to be running first.

With the server up, he opens Event Subscriptions, turns it On, enters the Request URL `<url>/slack/events`, and waits for Verified. Next he adds the bot event `app_mention`. For direct messages he also adds `message.im` and turns on App Home → Messages Tab. He clicks Save Changes and reinstalls if prompted.

Last, he runs `/invite @your-bot` in a channel and tries `@your-bot hello`. Without the invite, `chat.postMessage` fails with `not_in_channel`.